A maker of engineering-simulation software has a customer who applied straight to Anthropic for its safeguards program. A week later, the vendor's support developer sees an empty status on that customer's record and starts searching for a missing eligibility flag.

No such flag exists in this case. A customer who applies to Anthropic directly for Enterprise Frontier Safeguards (EFS) has no mark, and their status in `programs.efs` on the Claude Platform user profile can be empty until Anthropic approves them.

Only one troubleshooting step applies. The developer retrieves the individual user profile again without any beta whose name starts with `user-profiles-`, because some of those betas leave out `programs`. If the status is still empty after that, the developer asks the customer where their application stands.